A podcast network's developer is writing the file for a nightly show-notes job and cannot tell where the timing, the agent and the opening instruction each belong.

In Claude Managed Agents, Anthropic's hosted agent service, a scheduled job is a deployment, defined in `deployments/<name>.md` and synced with the `ant` CLI's `ant apply`. The file names its agent and environment (the sandbox configuration) by path. A reused environment is named by its `env_...` ID instead. The frontmatter holds `schedule`, `async_tools` and the rest of the create body.

The Markdown body becomes the kickoff, sent as a `user.message`. A sentence such as "Draft show notes for tonight's episodes" goes there.

Starting with an Outcome kickoff rather than a plain message changes the layout: `initial_events` goes in the frontmatter and the body stays empty. A file uses either the body or `initial_events`, never both.